# Questions administrators ask about lower-ranked Claude Code managed sources

**My `managed-settings.json` wasn't selected. Is it ignored completely?**
No. Under the default `"first-wins"` behavior, most keys come only from the single managed source that Claude Code selects, but a set of cross-source keys is read from every admin source. Remote settings, MDM or OS-level policies and managed settings files are the admin sources.

**Does the HKCU registry count?**
It doesn't. HKCU is user-writable and is therefore not an admin source.

**Can the file hold machine-specific sandbox paths while claude.ai delivers the rest?**
Yes. `sandbox.bwrapPath`, `sandbox.socatPath` and `sandbox.ripgrep` can all be set by a lower-ranked MDM policy or file. So can `sandbox.filesystem.disabled`, `sandbox.network.strictAllowlist`, `allowAllClaudeAiMcps` and `forceRemoteSettingsRefresh`.

**Where can a commit-trailer opt-out go?**
An opt-out in `attribution` counts from any tier. The deprecated `includeCoAuthoredBy` key works the same way.

**What if both the machine and the server set `allowedProviders`?**
That key follows its own rule for combining a machine list with a server-managed one, given in the Scope note of its settings reference entry. It requires Claude Code v2.1.285 or later.

**How do I find an MCP allowlist value that lost?**
Run `/status` inside Claude Code, or run `claude doctor`. Each reports the source and the key whenever an admin source sets `allowManagedMcpServersOnly` or an `allowedMcpServers` list that isn't the value in force.